**Which browser versions support SharedArrayBuffer for a Zoom Meeting SDK Web app, including phones?**

The SharedArrayBuffer guide in the partner-built Zoom plugin, from the anthropics/knowledge-work-plugins repository, lists six browsers with full support when the page sends the COOP/COEP headers (`Cross-Origin-Opener-Policy` and `Cross-Origin-Embedder-Policy`):

| Browser | Version |
|---|---|
| Chrome | 92+ |
| Edge | 92+ |
| Android Chrome | 92+ |
| Firefox | 79+ |
| Safari | 15.2+ |
| iOS Safari | 15.2+ |

Chrome, Edge and Android Chrome share the version 92 threshold, Safari and iOS Safari both start at 15.2, and Firefox starts at 79. On mobile, that means Android Chrome 92+ and iOS Safari 15.2+. SharedArrayBuffer is the shared-memory API behind Zoom features such as 720p video sending.